**Self-test: choosing inputs for a Claude app eval**

An eval for a Claude-powered application runs the app over a set of inputs and grades each output. These exercises cover where the inputs come from.

**1. Put these sources in order of preference: synthesized inputs, support tickets, production logs, hand-written examples.**

Production transcripts or logs come first. Bug reports, support tickets and "this went wrong" examples are second, hand-written examples are third, and inputs synthesized from the codebase are last.

**2. Must the top-ranked available source always be used?**

No. Two conditions apply: the source has to be available, and the app's owner has to be comfortable using it. The first source in the ranking that meets both is the one to use.

**3. A team running a Claude-based coding helper keeps no request logs. What should it ask about next?**

It should ask whether a channel or tracker collects bug reports and complaints. Such inputs are often the most valuable in an eval, because each is a case that someone complained about.

**4. Name the three options when production inputs contain PII (personally identifiable information) that can't sit in a repo, or when a retention policy will force their deletion.**

One option keeps only identifiers in the repo and has the runner, the script that executes the eval, fetch the real inputs at eval time, so nothing sensitive is written to disk. A second has the owner pull and anonymize a sample. A third rewrites every real input as a synthetic one.

**5. What rules govern such a rewrite?**

It preserves the shape and difficulty of the original and replaces the identifying content. The owner reviews the rewrites before they enter the eval.